**My Windows desktop app should list a Zoom meeting's breakout rooms by name and then join one. What calls does the Meeting SDK have for that?**

Everything goes through `IMeetingBreakoutRoomsController`. In the Zoom plugin's breakout rooms reference (partner-built, in anthropics/knowledge-work-plugins), `GetBreakoutRoomsInfoList()` returns an `IList<IBreakoutRoomsInfo*>`. Each item gives its name through `GetBreakoutRoomName()` and its ID through `GetBID()`. To enter a room, call `JoinBreakoutRoom()` with the room ID; to exit, call `LeaveBreakoutRoom()`.

```cpp
IList<IBreakoutRoomsInfo*>* pRoomList = pController->GetBreakoutRoomsInfoList();
for (int i = 0; i < pRoomList->GetItemCount(); ++i) {
    IBreakoutRoomsInfo* pRoom = pRoomList->GetItem(i);
    wprintf(L"Room: %s (ID: %s)\n", 
            pRoom->GetBreakoutRoomName(), 
            pRoom->GetBID());
}

pController->JoinBreakoutRoom(L"room-id");

pController->LeaveBreakoutRoom();
```